When transaction documents have to be reviewed at volume, the task includes singling out the items that deserve more attention. A Claude Marketplace listing describes a capability for this purpose: "Review transaction documents at volume and flag what needs a closer look." The description is of due diligence in Legora, the Claude-powered legal work platform, in the words of Legora's listing.